`role` is the body parameter of the Claude API's Update User endpoint (`POST /v1/organizations/users/{user_id}`), and it holds the new role for the User. Five values are defined: `"billing"`, `"claude_code_user"`, `"developer"`, `"managed"` and `"user"`. Not every organization accepts all five, because the accepted values depend on the organization type. A body that sets the role to `user` looks like this:

```json
{
  "role": "user"
}
```